**Q: I keep seeing two different sets of caching prices for Claude Haiku 5.5. Is one of them out of date?**

Both are current, because Claude Haiku 5.5 is priced by prompt length, with the dividing line at 100,000 tokens. The prompt caching rates follow the same split. Per million tokens:

| Prompt length | Base input | 5-minute cache writes | 1-hour cache writes | Cache hits and refreshes | Output |
| --- | --- | --- | --- | --- | --- |
| Up to 100,000 tokens | $0.10 | $0.125 | $0.20 | $0.01 | $0.50 |
| Over 100,000 tokens | $0.50 | $0.625 | $1 | $0.05 | $2.50 |

Every price in the longer tier is five times its shorter-tier counterpart. Cache reads and cache writes count toward a request's prompt length, so include cached tokens when working out which row applies.